The beta endpoint of the Anthropic Python SDK carries requests that include turn-scoped system messages, which are `role: "system"` entries with `clear_at: "next_user_message"`. The feature is in beta, and its header is passed in `betas`. Type hints for messages, tools and tool results come from `anthropic.types.beta`.

```python
import anthropic
from anthropic.types.beta import (
    BetaMessageParam,
    BetaToolParam,
    BetaToolResultBlockParam,
)

client = anthropic.Anthropic()

response = client.beta.messages.create(
    model="claude-fable-5-1",
    max_tokens=16000,
    betas=["mid-conversation-system-clear-at-2026-08-21"],
    tools=tools,
    messages=messages,
)
```

Here `tools` is a `list[BetaToolParam]` and `messages` is a `list[BetaMessageParam]` for Claude Fable 5.1.